**Q: Best way to install Claude Code on a Mac? Same for Linux?**

Yes, macOS and Linux share one recommended command. Run this in a terminal:

```bash
curl -fsSL https://claude.ai/install.sh | bash
```

The README of Anthropic's anthropics/claude-code repository labels this method "MacOS/Linux (Recommended)". Homebrew is listed as another option for the same two systems, with `brew install --cask claude-code`, but the `install.sh` command is the one that carries the recommended label. Installing through npm is deprecated. When the installation has finished, navigate to your project directory and run `claude`. For more installation options, uninstall steps, and troubleshooting, the README points to Claude Code's setup documentation.